**Q: Hold notice in claude-for-legal: what are recipients told not to do?**

The default notice template in the litigation-legal plugin's legal-hold skill has a "DO NOT" list with two items. Custodians, the employees who receive the notice, must not delete, modify, destroy or dispose of any potentially responsive material. They also must not auto-delete or "Inbox Zero" any email or messaging.

For borderline material, the template gives a rule partly in capitals: "IF YOU ARE UNSURE whether something is covered, ERR ON THE SIDE OF PRESERVING." An employee who cannot tell whether an old message thread falls within scope is told to keep it.